**How do I get rid of the login-method picker in Claude Code and send everyone straight to our cloud gateway?**

Use a managed source on the machine, such as `managed-settings.json`. When that source contains either `forceLoginGatewayUrl` or `forceLoginMethod: "gateway"`, the `/login` command skips the picker and opens directly on the Cloud gateway screen.

Either key alone is enough to hide the picker, but you should set the pair so that the screen connects:

```json
{
  "forceLoginMethod": "gateway",
  "forceLoginGatewayUrl": "https://claude-gateway.example.com"
}
```

The first key tells Claude Code to send people to a cloud gateway instead of a first-party login. The second supplies the address, which matters because the screen offers no field for entering one.